**Q: Created an OpenShell sandbox by hand using the `policy.yaml` from claude-quickstarts' `openshell/` demo. Every worker call gets 403, even the heartbeat. Cause?**

If the response contains `"error":"policy_denied"`, the sandbox was created from `policy.yaml` exactly as it sits on disk. That file still has the placeholders `SESSION_ID` and `ENVIRONMENT_ID` in its paths, so the worker's real requests are denied, starting with the heartbeat.

In a normal run, the demo's `on-work.sh` script fills in the two IDs with `sed` before it calls `sandbox create`. A sandbox that you create yourself needs the same step: substitute the actual session ID and environment ID into the policy first, and create the sandbox from the filled-in version.